While having her shop's assistant reviewed, a product manager named Ingrid notices that there is a whole task it has never handled. She asks whether she can fold that missing capability into the conversion work already under way.

The commerce-builder Claude Code plugin, from the repository anthropics/commerce-agents, gives that job to a different command. `/review-commerce-agent` maps an agent that already exists, compares it with the reference row by row, and converts the rows the user picks. A flow that the reviewed agent lacks is left to `/add-commerce-flow`, typed with the flow as its argument:

```
/add-commerce-flow <flow>
```

That command adds one shopping or merchant flow to an existing agent. It copies the flow's skill, wires the tools that the flow calls, and authors its first eval cases. It also reads the decision record that the review wrote into the project's `CLAUDE.md`, so Ingrid's review feeds into it.